What is the current model ID, how large is the context window, and what does the model cost? What breaks or behaves differently after a move to a newer Claude model? The first group of questions is answered by the current model information in Anthropic's `claude-api` Agent Skill, part of its Messages API material. The second is handled step by step, breaking changes and behavior shifts included, by the skill's `/claude-api migrate` subcommand.